**Questions and answers: how much setup does business-pulse need?**

These answers concern business-pulse, the skill in Anthropic's small-business plugin that gives an owner a one-page snapshot of the business, called the pulse.

*What does an owner say to get a pulse?*
Asking how the business is doing is enough. So is requesting a snapshot, a daily brief or a Friday recap, or saying "catch me up on the business" or "what am I missing." Start-of-week briefings are the exception, since they route to /monday-brief, which runs business-pulse first.

*Must every tool be connected?*
No. The skill has Claude attempt every available connector (an integration to a tool such as QuickBooks or HubSpot) and fit the report to what is there. One connector produces a partial pulse, and the full stack produces the full picture.

*Does the owner have to track down the data?*
The skill tells Claude: "Do the work — don't ask the user to help find the data."

*What happens with zero connectors?*
The skill calls this "a supported path, not a failure." Rather than stopping or sending the owner off to connect tools, Claude is to send one short message, once. It asks for the bank balance now and roughly a week ago, overdue invoices and overdue bills, this week's sales against a normal week, and whatever is already worrying the owner. Those answers fill the usual one-page pulse under the label "owner-supplied, not pulled," and sections without a number are skipped.

*Can an owner with nothing connected avoid typing figures?*
Yes. Claude is to suggest two sibling skills that work from a CSV export, `cash-flow-snapshot` and `report-builder`, while stating plainly that the picture they give is partial.